Polling a dream shows its status and token usage, but a developer may want a live view of the reads and writes that the pipeline performs. A dream, part of Claude Managed Agents in research preview, curates a memory store by running its pipeline in an underlying session, and that session's event stream provides the view. The transcript outlasts the job, because a terminal state archives the session instead of deleting it. The session to stream is named, from the time the dream is `running`, in `session_id` (Java `sessionId`, PHP `sessionID`, C# and Go `SessionID`).